**First time on call for our Claude Enterprise MCP tunnel. Could someone sketch the whole gap-free Docker Compose procedure before I touch anything?**

The procedure moves the host to a second Compose project and has five steps. Run all of them in one shell, in the install's deployment directory, after confirming that the install meets the four no-gap preconditions.

1. Edit the files in `config/`, unless you already have.
2. Start the new project's `mcp-proxy`.
3. Start the new project's `tunnel-client`.
4. Test with tool calls from Claude.
5. Stop the first project.

Steps 2–4 each include a check that must pass before you continue. If the change involves new images, begin with the "Upgrade to a new release" procedure, which sets the images before you start these steps.